**Runbook: A Claude Managed Agents Session Seems Stuck**

Use these steps when someone reports that a session, the stateful interaction between your application and an agent, has gone quiet.

1. **Read the status.** It is one of four values, ordered as `rescheduling -> running <-> idle -> terminated`.

2. **If it is `running`,** the agent is actively working. It entered this state from `idle` on receiving a new event and will return to `idle` when finished. You may still send events, and messages wait in a queue and are processed in order.

3. **If it is `rescheduling`,** a retryable error occurred, and the session is ready for the orchestration system to pick it up again.

4. **If it is `idle`,** the current task is over and the agent needs input. Check `stop_reason` to learn which case applies: waiting for a `user.message`, blocked until a `user.tool_confirmation` or `user.custom_tool_result` arrives, or paused at the session budget cap.

5. **Choose the reply to match.** An `idle` session normally accepts events. Under `requires_action` (waiting on your client) or `budget_reached` (paused at its budget), it takes only settle events, which resolve in-progress work: `user.tool_confirmation`, `user.tool_result`, `user.custom_tool_result` and `user.interrupt`. A session with async tools that is waiting on your client usually accepts a `user.message` as well.

6. **Search the event stream for `session.error`.** Errors are reported through these events and never as a status value.

7. **If it is `terminated`,** the session has ended irreversibly, by completion or by an unrecoverable error. Fetch it to see which.